**Getting `/write-spec` and the other PM commands**

Someone who wants slash commands for product work, such as `/write-spec` or `/roadmap-update`, first registers Anthropic's knowledge work marketplace:

```
claude plugin marketplace add anthropics/knowledge-work-plugins
```

With the marketplace in place, a second command pulls in the plugin itself:

```
claude plugin install product-management@knowledge-work-plugins
```

What these two lines install is Anthropic's Product Management plugin, built mainly for Cowork and usable in Claude Code as well.